People who want to produce slide decks and designs with Claude can do so in the third-party (3P) version of Claude Desktop, where the two features built for that work reached general availability, according to Anthropic's changelog. The features are named Design and Slides. "3P" is the short form of "third-party," and the announcement applies to Claude Desktop on third-party.